**Three follow-up instructions, one Claude Managed Agents session that's still busy with the first task. Fire them all now, or will they get shuffled?**

Send them now. A Managed Agents session takes events while its status is `running` or `idle` and processes them in the order you sent them, so the second instruction doesn't have to wait for a reply to the first.

Two states break that pattern, and in both the session accepts only settle events instead of new messages. One is `stop_reason: requires_action`, where the session is waiting on your client and a `user.message` returns a 400 unless the session has async tools. The other is `budget_reached`, where the session has paused at its budget and resumes once you change or remove that budget.